AI assistants that need high-quality reasoning form one of the two main areas where Claude is used at L'Oréal. Software development is the other: across its development lifecycle, the beauty company reaches Claude through tools such as GitHub Copilot and Claude Code. Both uses are described in the Claude Platform case study "L'Oréal advances conversational analytics with Claude."